Among a person's other work on Claude's Artifacts page, there can be a page recording a brand's colors, type and components, which the person can open, edit and share. That page is a design system, and it shows up there because a design system is an artifact. It's available as a beta feature to Pro, Max, Ultra, Team and Enterprise plans, with the Free plan excluded.